# Troubleshooting: using Claude for research work

These entries draw on the Claude Academy course AI Fluency for Scientists (beta), which is written for life scientists.

**The answers are generic.**
AIs tend to respond generically when they lack context about your work. Give the AI your research, your methods and your goals, and make that context persist between sessions so that it is still there the next time.

**You keep repeating the same weekly literature request.**
Turn the chat into a skill, which is saved work that you can trigger whenever you want. In the chat where you did the work, write:

> Set up a skill so that when I say "give me my weekly news report," you do all of this again, with my feedback built in.

**Claude can't save the skill for you.**
Ask it for a step-by-step guide instead.

**You built an agent and can't tell what it will do.**
An agent is an AI that works toward a goal on its own. To understand the path yours will follow, ask Claude in the same chat:

> Now make a diagram to help me understand the workflow that the agent will follow, broken down into granular steps, with an input and an output at every step.

**A new model has come out and you don't know whether it helps you.**
Releases are frequent, and public scores reveal little about your particular work. Keep a personal benchmark made of the tasks you care about. With it you can tell in minutes whether the new model handles your work better. Decide ahead of time what you will do when it does.